**Reading or changing one credential in a Claude API vault**

Working with one specific credential in the Claude API requires two identifiers in the path, the vault's and the credential's. To change the credential, send `POST /v1/vaults/{vault_id}/credentials/{credential_id}`. To fetch it, send `GET /v1/vaults/{vault_id}/credentials/{credential_id}`. The beta Vaults API labels the POST call Update a Credential and labels the GET call Retrieve a Credential.